**Q: My account has a role on our Google Cloud project, so I assumed it could apply any Anthropic Terraform resource. Is that true for `anthropic_external_key` too?**

Not necessarily, because it depends on which role you hold. With `platform = "google_cloud"`, which selects Claude Models on Google Cloud (Anthropic managed), the Anthropic Terraform provider authenticates with Application Default Credentials. The account behind those credentials needs an IAM role on the project.

Resources that act on your whole organization have a specific requirement: `roles/claude.admin`. Both `anthropic_external_key` and `anthropic_workspace` are in that group. Before you apply a configuration that contains either one, confirm which account your Application Default Credentials represent and that it has `roles/claude.admin`.